# Worked example: handing a bug to its owners with Claude Tag's `!fork`

Priya has been working through a checkout error with Claude Tag (Claude in Slack) in a thread in `#support`, a public channel. The cause turns out to lie in code that the payments team owns, so the discussion should continue in `#payments`. That channel is public as well, and both Priya and Claude are members of it.

From inside the support thread, she uses the `!fork` command, which continues a thread's conversation in a new thread. She picks `#payments` from Slack's `#` autocomplete and adds a prompt:

```text
@Claude !fork #payments write up this checkout error and list what we ruled out
```

Three things follow.

First, a new top-level message from Claude appears in `#payments`. It contains a link back to the support thread, together with Priya's prompt. Claude continues in the replies under that message.

Second, Claude starts on the write-up in the new thread straight away. The prompt is what sets the new thread in motion, and `!fork` requires one, so the text after the channel mention could not have been omitted.

Third, Claude replies in the original `#support` thread with a link to the new thread. A colleague who had been following the support discussion can click through and see where it went.

The two threads now point at each other: the opening message in `#payments` leads back to the support thread, and Claude's reply in `#support` leads forward to the payments thread.